**A 400 error after cleaning up an assistant turn in a tool loop**

An agent loop that tidies the assistant message before sending tool results can fail on Claude Opus 5.6. Rewriting a block of thinking, shuffling the order of those blocks, or discarding some of them leads to a 400 error from the Messages API. Blocks with no visible content still belong in the message. The rule concerns `thinking` blocks: pass the received assistant message back unchanged, empty ones included.